**Q: The screenshots I want Claude to read are hosted online. I figured I'd have to save each one to disk first so LlamaIndex can pick them up. Right?**

You can skip the saving step. LlamaIndex has a helper, `load_image_urls`, that turns a list of URLs into image documents, the objects that `AnthropicMultiModal` (LlamaIndex's multi-modal class for Claude) accepts. The Claude Cookbook "Multi-modal" notebook, published March 8, 2024, uses it in Python like so:

```python
from llama_index.core.multi_modal_llms.generic_utils import load_image_urls

image_urls = [
    "https://venturebeat.com/wp-content/uploads/2024/03/Screenshot-2024-03-04-at-12.49.41%E2%80%AFAM.png",
]
image_url_documents = load_image_urls(image_urls)
```

Note that the argument is a list even when there is one URL. The notebook then passes `image_url_documents` to the `complete` method of `AnthropicMultiModal`. It also fetches the image with `requests`, but that fetch serves to display the picture with `matplotlib`.